**I'm writing a parser for the call that lists a service account's workspaces. What shape does the JSON have?**

The response from the Claude API's beta List Workspaces For Service Account endpoint (`GET /v1/organizations/service_accounts/{service_account_id}/workspaces`) has two top-level fields. `data` is an array of `BetaServiceAccountWorkspaceMember` objects, and `next_page` is a string cursor for the next page, or null if no results remain. An example 200 response with placeholder values:

```json
{
  "data": [
    {
      "created_by_actor_id": "created_by_actor_id",
      "implicit": true,
      "service_account_id": "service_account_id",
      "type": "service_account_workspace_member",
      "workspace_id": "workspace_id",
      "workspace_role": "workspace_admin"
    }
  ],
  "next_page": "next_page"
}
```

The entry shown has six fields: `created_by_actor_id`, `implicit`, `service_account_id`, `type`, `workspace_id` and `workspace_role`. Make sure that your parser accepts null for `next_page`.